**Q: Before I wire it in: does fine-grained tool streaming work on Claude Models on Google Cloud (Anthropic managed), or is it one of those "test it and see" features?**

It's supported. Fine-grained tool streaming is listed as available on this Anthropic-operated platform, unlike unconfirmed features such as Managed Agents webhooks or thinking block-binding controls.

One caveat is attached, and it concerns the `eager_input_streaming` field. If a request that includes the field comes back with a 400, leave `eager_input_streaming` off. A practical way to prepare is to make the field easy to switch off in your request-building code, so that a 400 means changing one setting and not rewriting the integration.